**Audio, video and screen share compared in the Zoom RTMS example configuration**

The partner-built Zoom plugin, part of Anthropic's knowledge-work-plugins repository, gives a complete example configuration for Zoom RTMS in an object named `mediaParams`. Three of its blocks describe sound and pictures: `audio`, `video` and `deskshare`, the last being screen share.

| Field | `audio` | `video` | `deskshare` |
|---|---|---|---|
| `codec` | 1 (L16/PCM) | 7 (H.264) | 5 (JPG) |
| `resolution` | not set | 2 (HD 720p) | 2 (HD) |
| `fps` | not set | 25 | 1 |
| `data_opt` | 1 (mixed stream) | 3 (single active speaker) | not set |
| `content_type` | 1 (RTP) | not set | not set |
| `sample_rate` | 1 (16kHz) | not set | not set |
| `channel` | 1 (mono) | not set | not set |
| `send_rate` | 20 | not set | not set |

Only `codec` appears in all three blocks, with a different value in each. Video and screen share agree on resolution, since both use 2, and they differ in frame rate and codec. Video runs at 25 frames per second in H.264, while screen share runs at one frame per second as JPG. The plugin's RTMS reference states the rule for video as JPG or PNG when fps is 5 or lower and H.264 above 5, and it describes JPG as good for static slides.

The `data_opt` field is set for audio and video but left out of `deskshare`. Audio's value of 1 selects a mixed stream of all participants, and video's value of 3 selects the single active speaker. The remaining audio fields specify RTP content, sampled at 16kHz in mono, with `send_rate` at 20.